**Q: The IP allowlist response shows enforcement as disabled. Can I flip that boolean to true through the API?**

There are two corrections here. In the response from `GET /v1/organizations/ip_allowlist`, the Claude API's beta Get IP Allowlist endpoint, `enforcement` is an object, not a boolean. Its `type` is `"enabled"` when the organization's allowlist is enforced and `"disabled"` when it is not:

```json
"enforcement": { "type": "disabled" }
```

The field is also read-only. Enforcement is turned on or off in the organization's settings, so that is where to make the change. A script can still read `enforcement.type` to confirm which state the organization is in.